**Q: Self-hosted Agent Proxy for Claude Code: requests that use a secret return 502. Also, my secrets file edit did nothing. Why?**

The proxy refuses with HTTP 502 each request that needs a secret value it can't read. It gives the same refusal when the value is empty or contains control characters. Check that the proxy can read the source named in the entry's `material` field, and that the stored value is nonempty and free of control characters.

The edit had no effect because the proxy reads its secrets file, the YAML file of entries that secret references point to, only at start. Restart the proxy after each change to that file. Check the YAML before you restart, because the proxy doesn't start if the file doesn't parse.